**Case study: four rejections while reworking a warehouse tool on the Claude API**

A developer revises a strict tool (one with `strict: true`) that looks up shelf codes. Four drafts are rejected at request time, and `...` below marks error text that varies.

The first draft tries to exclude test codes:

```
^(?!TEST)[A-Z]+$
```

The API returns `Invalid regex in pattern field: ...`. A strict tool's `pattern` cannot hold a lookahead such as `(?!TEST)` or a lookbehind, and syntax errors raise the same message. The developer removes the lookahead.

The second draft requires a doubled first letter:

```
^([A-Z])\1[0-9]+$
```

This time the error is `Unsupported regex feature in pattern field: ...`. The `\1` is a backreference, which strict mode can't compile. Word boundaries and large `{n,m}` ranges are further examples of such features. Simplifying the pattern is the fix, so the backreference goes.

Next, the developer sets `defer_loading: true` on all tools, the tool search tool included. The response is `At least one tool must have defer_loading=false`. At least one tool has to lose `defer_loading`, and the tool search tool is never to be deferred.

Finally, the revised tools are used to replay a saved conversation on a model with preserved thinking. That fails with `The block is bound to a different conversation`, because a thinking block was sent back after the tools had changed. Changing the system prompt or a message before the block has the same result. Dropping the invalid thinking blocks lets the conversation continue, and appending updates instead of editing sent content prevents the error.